Resource links were one of the alternatives considered in SEP-1865, the proposal created on 2025-11-21 that defined MCP Apps for the Model Context Protocol (MCP). Under this option, a server would predeclare its UI resources but return links to them in tool results. The proposal deferred resource links because of gaps in performance optimization. In the accepted design, tools instead reference their predeclared `ui://` resources through metadata. SEP-1865 is Final and preserved as a historical record, so the current MCP specification is the place for authoritative requirements.